For the operations screen of a database migration assistant, a developer wants a small indicator: did the API condense this long conversation's context on the latest turn, and did that succeed? The first draft printed the whole block to the console.

With compaction, the Claude API's beta context-management feature enabled by `compact-2026-01-12`, a response can include a compaction block. In the Anthropic C# SDK, `TryPickCompaction` detects it and yields a `BetaCompactionBlock`. Its `Content` property is null if compaction failed, which is the signal that the indicator needs. The content itself can hold secrets, so it should not be shown or logged. Check only whether it is non-null, as in this loop over a `BetaMessage` named `resp`:

```csharp
foreach (BetaContentBlock block in resp.Content)
{
    if (block.TryPickCompaction(out BetaCompactionBlock? compaction))
    {
        Console.WriteLine($"compacted: {compaction.Content is not null}");
    }
}
```